**Q: So I've written a little script to list everyone who was in a Zoom meeting and how long they stayed. When should it run, and how does it know the time is right?**

It should fetch the participant report after the meeting has ended. In the Reports pattern of the Zoom plugin for Claude (anthropics/knowledge-work-plugins), code waits for the end of the meeting, typically by polling or by waiting for the `meeting.ended` webhook, an HTTP event that Zoom sends to your server.

The plugin's sample then calls `getParticipantsList`, its helper for `/report/meetings/{meetingId}/participants`, and reads each participant's `name` and `duration` fields:

```javascript
const participants = await getParticipantsList(meetingId);
console.log(`Total participants: ${participants.length}`);

participants.forEach(p => {
  console.log(`- ${p.name}: ${p.duration} minutes`);
});
```

In the sample the waiting step appears only as a comment, so you write that part yourself.